**My Claude Code "task output swap refused" error says `output file identity changed`, but a teammate's says `tasks dir moved or linked`. Are these different bugs?**

They report the same condition. Claude Code keeps each Bash command's output in a file under its temp directory and checks the path whenever it opens that file. The words in parentheses after `task output swap refused` identify which check failed. Reasons you can see there include:

- `tasks dir moved or linked`
- `output symlink was re-pointed`
- `output file identity changed`
- `not a regular file`

Each of them means that something at the output path, or somewhere along it, has stopped being the file Claude Code created. The messages can differ in one other way: a `To recover:` sentence is attached to only some reasons, so one of you may see recovery instructions while the other doesn't.